**How to add the Instrument Data to Allotrope skill for your organization in Claude.ai**

These steps are for Organization Owners on a Claude Team or Enterprise plan. The skill, named `instrument-data-to-allotrope`, converts raw lab instrument files into standardized formats. It was designed for the lab scientists, data managers and informatics teams who need consistent instrument data but do not want to write the conversion code from scratch.

The skill ships as a downloadable ZIP file. The same skill can also be uploaded to Claude.ai by an individual user or installed in Claude Code, but the procedure below is the organization route.

1. Download the ZIP file for the `instrument-data-to-allotrope` skill.
2. Open Organization settings, search for "Skills", and click the first result.
3. Check two switches there, one for skills and one for code execution. Both must be turned on.
4. Open your organization's skills and plugins.
5. Select the add button at the top.
6. Upload the skill's ZIP file.

Note the order: the settings check comes before the upload. Turning on skills alone is not enough for step 3, since code execution has its own switch. In step 6, the file that you upload is the ZIP itself, so there is no unzipping step in this route.